**Simulator selection in parallel Claude Code Desktop sessions**

The iOS Simulator pane, in public beta in Claude Code Desktop on macOS, shows an app running on a simulated iPhone or iPad beside the conversation. When several sessions run in parallel and a session's prompt names no simulator, Claude picks a running simulator that no other session is using. Skipping a simulator that another session is using requires Claude Desktop v18.35363.0 or later. The pick isn't a lasting reservation: once Claude finishes responding in one session, a different session can install its build on that same simulator.